**Beyond orders and prices: the rest of the tool list**

Kenji keeps the books for his household and wants a fuller picture of his crypto activity than his open orders give him. He wonders whether Claude has any tools for transactions, for sub-accounts, or for how much he has traded.

The Revolut X plugin in the Claude marketplace lists 15 tools in total, and four of them are named for those topics:

```
revx_get_transactions
revx_get_transaction
revx_get_sub_accounts
revx_get_trading_volume
```

Note that `revx_get_transactions` (plural) and `revx_get_transaction` (singular) are two separate tools. The other eleven of the 15 concern balances, orders and fills, such as `revx_get_balances` and `revx_get_order_fills`, and market data, such as `revx_get_pairs` and `revx_get_candles`. Kenji can use the Revolut X plugin for lookups only, since it does not place, replace or cancel orders.